**Numbering the lines of a snippet**

Dmitri teaches a programming course and is building a Claude Code mod that puts short examples in a pane. He wants to say "look at line 2" during class, and he has been typing the numbers at the start of each line himself.

The mod's `Code` element, which draws source text in Claude Code's syntax colors, can do the numbering. Setting `startLine` numbers the lines from that value. For the language, there are two routes: name it in `language`, or pass a `path` and let Claude Code infer the language from it.

```javascript
Code({
  language: 'javascript',
  startLine: 1,
  source: "const name = 'mods'\nconsole.log('hello ' + name)",
})
```

This JavaScript draws two numbered lines in color. Students in the VS Code extension see only plain text, without the colors or numbers.